Annotations in the Zoom Cobrowse SDK let agents draw and highlight on the shared screen, according to the Cobrowse SDK features reference in the partner-built Zoom plugin for Claude. A developer enables them when creating the `ZoomCobrowse` instance. The options object takes a `features` object with `annotations` set to `true`, placed next to `sdkKey` and `token`:

```javascript
const cobrowse = new ZoomCobrowse({
  sdkKey: SDK_KEY,
  token: token,
  features: {
    annotations: true
  }
});
```